# Code review: formatting a spend limit row in Python

This Python function formats one parsed row from the Claude API's List Effective Spend Limits endpoint (`GET /v1/organizations/spend_limits/effective`, beta organization API, Claude Enterprise organizations only).

```python
def describe(row):
    cap = int(row["amount"])
    spent = int(row["period_to_date_spend"])
    who = row["actor"]["name"] or "deleted user"
    return f"{who}: ${spent} of ${cap}"
```

**The cap can be null.** `amount` is a non-negative integer decimal string or `null`, so `int()` can fail. A null means no limit for this row's `period` alone. Periods resolve independently, so another one may still cap the member.

**Spend can be fractional.** Metered usage is not rounded to whole cents, and `period_to_date_spend` may carry up to three decimal places, as in `"12050.5"`. Parse it with `Decimal`. It also reads `"0"` when the spend reading is temporarily unavailable, so a zero does not prove inactivity.

**The units are wrong.** Both values are in the minor unit of `currency` (cents for USD), which is the ISO 4217 code of the organization's billing currency. The hardcoded `$` ignores this.

**The actor may not be a user.** A scoped Admin API key has the type `scoped_api_key_actor` and a `scoped_api_key_id`. For users, a null `name` or `email_address` means an unavailable or a deleted account, and only `deleted` being true identifies deletion.

```python
from decimal import Decimal

def describe(row):
    actor = row["actor"]
    if actor["type"] == "scoped_api_key_actor":
        who = actor["scoped_api_key_id"]
    elif actor["deleted"]:
        who = "deleted user"
    else:
        who = actor["name"] or actor["user_id"]
    spent = Decimal(row["period_to_date_spend"])
    cap = row["amount"]
    if cap is None:
        cap = f"no {row['period']} limit"
    return f"{who}: {spent} of {cap} ({row['currency']} minor units)"
```